**Stepping back a version leaves reasoning behind**

Midway through a task, a fallback might send a conversation from a newer model to an older one. The call goes through, yet the reasoning the newer model accumulated is absent from that point on. This happens from Claude Fable 5.2 down to Claude Fable 5 after a router or fallback switch, and from Claude Mythos 5.2 down to Claude Mythos 5. What gets dropped is the 5.2 model's thinking blocks, which the older model is unable to read.